What is the final step once Terraform has built a Google Cloud Storage bucket for customer-owned storage in Enterprise Frontier Safeguards (beta)? First comes a 10-minute pause so the grants can take effect. By that point, an Admin API user has already registered the bucket, fetched `customer-bucket-setup-gcs.tf` from the Claude Console, and run `terraform init` followed by `terraform apply`, and closes out by activating the bucket. Someone working in the Claude Console instead ends by clicking **Test setup** and waiting for the **Ready** result.